The data model for a construction-bid analyzer is on the whiteboard. The team has drawn a many-to-many table between its customer records and the Claude organizations that will pay, expecting to sort out the details after the first few customers sign up.

Linked billing, in beta on the Claude API, allows a narrower shape. It connects a customer's Claude organization to a user profile, a record in the developer's own organization that stands for a customer. Within one app, the link is one-to-one: a customer's organization can link to only one of the developer's profiles, and a profile can link to only one organization. The team should settle which profile stands for which organization before linking the first customer. Their table becomes one profile ID per paying Claude organization, planned ahead of the first approval.